**Q: If my MCP server exposes a big document as a resource, doesn't the whole thing automatically get dumped into the model's context?**

Not automatically. With Model Context Protocol (MCP) resources, which are read-only data sources a server exposes, the AI application accesses the data directly and chooses what to do with it. It can select only the relevant portions, search the data using embeddings or keyword search, or pass the raw data straight to the model.

Sending everything is one of those options, but it is the application's choice, because resources are application-driven. A travel assistant that reads calendar data, weather information, travel preferences and past trips might hand them to the model as they are, or it might pick out a subset first.